The Pyvar Arch Compute plugin in the Claude marketplace includes a single component, a skill named pyvar-arch-compute. This skill supplies architecture notes, and its intended readers are people who contribute to the pyvar codebase, which is hosted on GitHub at github.com/fibtecltd/pyvar.